A veterinary technician believes that small clinics lose hours to a paperwork problem, and he is thinking about building a product to fix it. Before quitting his job, he wants to know whether the problem is real, who else already tries to solve it, and what clinic owners would say about it.

Those three questions match three topics in "The founder's playbook: Building an AI-native startup," which Anthropic published on May 14, 2026. The playbook covers how to validate a problem hypothesis with AI, meaning how to test a belief that a problem exists. It covers how to map a competitive landscape with AI, which addresses who else is in the market. It also covers how to run customer discovery with AI, the work of learning from prospective customers. The playbook comes with practical exercises, frameworks, and prompts for using Claude.